**The `ant` CLI in a Google Cloud self-hosting setup**

The `ant` CLI plays a smaller part when you self-host a Claude Managed Agents (beta) sandbox on Claude Models on Google Cloud (Anthropic managed). You don't install it on the worker host or start the `ant` worker, and you generate no environment key. Your own worker runs instead, and you supply it with the environment ID. On your own machine, where you read queue stats and create sessions, either `ant` or the SDK is still required.